The `example-run/` directory in the support-desk example of Anthropic's single-agent-loop-kit holds two real runs of the example's runbook. One records a fold, the kit's term for turning a subagent into a skill and tools in the main agent, with its plan, results, traces and diff. The other, in `as-tool/`, gives the same material for a subagent called as a tool. The directory is meant to be read after the audit.